Bootstrapping is the last manual step for a platform team at a cargo-drone maker. They hope to script even the rule that hands their automation its top-level organization permission.

That step stays manual. The Anthropic Terraform provider manages federation rules on the Claude API through `anthropic_federation_rule`, using a federation profile whose rule has `org:admin` or a login with `--scope org:admin`. Holding `org:admin` still doesn't unlock every change. Some changes need the Claude Console, and managing a federation rule that grants `org:admin` is one of them.

The team therefore splits the work. Someone manages the `org:admin` rule in the Claude Console, and the automation uses the resulting federation profile for organization resources such as workspaces, service accounts and federation issuers. Other changes carry the same Console requirement, so this rule is an example rather than the whole list.